**Cortex AppSec plugin for Claude Code: it runs both before and after tool calls, correct?**

Correct. The Claude plugin marketplace listing for Cortex AppSec (Palo Alto Networks) shows two components tied to tool calls among what the plugin includes. The first, PreToolUse, is labeled "Runs before a tool call." The second, PostToolUse, is labeled "Runs after a tool call."

Between them, the two components cover both sides of a tool call in Claude Code: PreToolUse comes ahead of the call and PostToolUse follows it. Both are part of the same Palo Alto Networks plugin, which its listing describes as providing real-time SAST guardrails and supply chain package risk enrichment.